To find a developer's spend on a Claude apps gateway when you know only part of their email, display name, or OpenID Connect `sub`, search `/v1/organizations/spend_limits/effective` with a case-insensitive substring in `q`. When the exact `sub` values are known, pass each one as `user_ids[]`. Rows can be narrowed to `daily`, `weekly`, or `monthly` by repeating `period[]`. Any fronting proxy or load balancer captures search terms and user IDs in its access logs, because GET query strings carry `q=` and `user_ids[]=`.

```
GET /v1/organizations/spend_limits/effective?user_ids[]=robin-0001&period[]=weekly
```